**Code review: Security posture drift report**

The pull request adds a Python script for results from the Claude Compliance API Security posture endpoint, `GET /v1/compliance/organizations/{organization_id}/security_posture`. The job uses a key for the parent organization. It compares two saved response bodies and matches runs to recorded activities.

```python
def drift(old, new):
    before = {c["id"]: c["status"] for c in old["controls"]}
    for c in new["controls"]:
        if c["id"] in before and before[c["id"]] != c["status"]:
            print(c["id"], "an admin changed this setting")

def org_read(activity):
    return activity["organization_uuid"]
```

**Comment 1, on the printed message.** It claims too much. A status can differ between runs while every setting stays untouched: an end date may have come, or Anthropic may have changed a recommended value. Print the old and new status without naming a cause.

**Comment 2, on what `drift` compares.** Please include `current_value` in the report. If Anthropic changes the wording of a current value, an accepted risk attached to it is not in effect, so a control that was `failed_check_accepted_risk` deserves a look at its wording first.

**Comment 3, on `org_read`.** With our key this returns `None`. In the `compliance_api_accessed` activity that the endpoint records, `organization_uuid` is `null` whenever the request came from a key for the parent organization.

**Comment 4, the fix.** Take the organization from the activity's `url`, which names the organization that the request read. That works for every linked organization the job visits.